**Q: How close can I get to "always call this one tool" on Claude Opus 5.6?**

You can steer the model toward it, but you can't guarantee it. Claude Opus 5.6 doesn't support forced tool use, and the `tool_choice` types `tool` and `any` return a 400 error. The replacement has three parts. Set `tool_choice` to type `auto`. Use strict tool use (`strict: true` on a custom tool whose `input_schema` fits the JSON Schema limitations) or structured outputs. Then tell the model in the prompt when the tool applies, with a line like "Use the get_weather tool." Even so, Claude Opus 5.6 might not make the call, so write a code path for a response that contains no `tool_use` block.